**Project knowledge base: how context crosses chats**

The project knowledge base is the way to share context among chats in a Claude project. Context is not shared across a project's chats unless the information has been added to it. Two chats sitting in the same project therefore don't automatically share context. To add information, use the "+" button in the knowledge base on the right side of the project's main page.